**We just had a production incident and fixed it. We use Claude Code with an eval suite in CI. Does the incident need anything there, and whose job is it?**

Yes, it needs an eval. Under the continuous evals practice in Claude Academy's AI-native SDLC playbook, every production incident gets one, meaning a prompt plus the checks that define an acceptable result. The team that owned the incident writes it. The eval is not removed once the fix ships. It stays in the suite as a regression test, so it runs again on the schedule and on later changes to CLAUDE.md, skills, or hooks.